Employees at a publishing house sign in through a browser window that their credential script opens. Finding a password and approving a phone prompt often takes longer than a minute, and the help desk lead suspects the app stops waiting too soon.

Claude Desktop on 3P, the third-party mode of Claude Desktop, waits 60 seconds by default for the credential helper, the script set in `inferenceCredentialHelper`, to finish. The key `inferenceCredentialHelperTimeoutSec` ("Credential helper timeout", since version 1.8089.0) changes that. It is an integer from 1 to 600, and it should be raised when the script opens a browser for sign-in. The help desk lead sets it to `300`, giving people five minutes.

The key is consent required: from a bootstrap server it needs user approval unless machine-scoped device management set that server's address or `trustBootstrapDelivery` overrides it. Setting it in the Enterprise Admin Console needs no approval.